**How do I find out how much of my score comes from a lucky build? My Claude app's prompt synthesizes a corpus that the eval then reads from.**

Run a no-change experiment before round 1 of the hillclimb, the loop in which you edit the app and re-run a fixed eval. Leave the prompt exactly as it is, rebuild the baseline corpus two or three times, and score every build in the same way. Since nothing was edited, the spread across those scores is build variance: the run-to-run randomness of the generation step. Treat that spread as a floor. The effect of a single prompt edit has to clear it before you can credit the edit with an improvement.